**Pairing session: two developers, one TypeScript schema**

Mira and Tomas are wiring Claude structured outputs into a TypeScript service. The feature makes Claude's response match a JSON schema sent with the request.

**Tomas:** Our ticket schema was copied out of an OpenAPI spec and cleaned up. Must we redefine it in Zod?

**Mira:** No. A schema from a spec, a file or runtime code can go to Claude as plain JSON. That route exists for schemas that aren't derived from a language type. We wrap it with `jsonSchemaOutputFormat()`.

```typescript
import { jsonSchemaOutputFormat } from "@anthropic-ai/sdk/helpers/json-schema";

const client = new Anthropic();

const response = await client.messages.parse({
  model: "claude-opus-5-6",
  max_tokens: 1024,
  messages: [{ role: "user", content: "Summarize this ticket: checkout is down for all users." }],
  output_config: {
    format: jsonSchemaOutputFormat({
      type: "object",
      properties: { title: { type: "string" }, urgent: { type: "boolean" } },
      required: ["title", "urgent"],
      additionalProperties: false
    } as const)
  }
});
console.log(response.parsed_output);
```

**Tomas:** So the wrapped schema is the `format`, and the call is `parse()`. Where does the result land?

**Mira:** On `response.parsed_output`, already parsed.

**Tomas:** What does `as const` buy us?

**Mira:** Type inference. With it, `parsed_output` here is `{ title: string; urgent: boolean } | null`. The `null` is part of the type, so our code has to account for it.

**Tomas:** Suppose we import the schema instead of pasting it.

**Mira:** The request still works, but an imported or generated schema leaves `parsed_output` typed as `unknown`.

**Tomas:** Anything Zod's helper does that this one skips?

**Mira:** Validation. `zodOutputFormat()` validates the response and `jsonSchemaOutputFormat()` does not, so a violation of an unsupported constraint such as `minimum` goes uncaught.